Nobody at the insurance company can say exactly how premiums are calculated, because the logic lives in old C++ and was never written down. A business analyst needs those rules in view before anyone agrees to change the system. The Code Modernization plugin, listed in the Claude marketplace, addresses this at the front of its process. Once `/modernize` has been run, the user receives four things: an assessment, an interactive map, the business rules mined from the code, and a plan. The mined rules matter most to the analyst, since they are drawn from the code itself. The plan is something the user approves, and the upgrade, rewrite or rebuild comes after it. Her team therefore has the assessment, map and rules in hand when deciding whether to give that approval.